**I assumed Claude Desktop kills an SSH session whenever our sandbox isn't working on the server. Is that right?**

Not by default. Claude Desktop 2.26454.0 or later asks Claude Code on the SSH host whether the sandbox from your Claude Desktop policy, which limits the network and filesystem access of shell commands, is turned on and running. If the answer doesn't confirm it, the session goes on, and shell commands can run outside the sandbox.

Administrators have two stricter options. You can refuse sessions on a host where the sandbox can't start, by setting `sshHostSandboxUnavailable` to `refuse` in Claude Desktop's configuration, or you can require the sandbox in the host's own settings.